Seconds after starting her containers, a QA analyst sends a test call through Claude to her team's private server and receives HTTP 502. The proxy's log has no `request started` entry at all.

For an Anthropic MCP tunnel built with `/create-docker-mcp-tunnel` (mcp-tunnels plugin), that combination has a listed cause. Either cloudflared, the agent that makes the outbound connection to the Anthropic tunnel edge, had not finished registering, or a rolling update was under way. The log she checked belongs to mcp-proxy, the Anthropic proxy behind cloudflared.

The fix is to wait for four `Registered tunnel connection` lines in the cloudflared log and then retry:

```bash
docker compose logs cloudflared | grep -i "Registered tunnel connection"
```

Containers take a few seconds to start, so a first empty result is a reason to rerun the command, not proof of failure.